**I have `web_search` enabled next to one of my own tools. A Claude API response just arrived with a `server_tool_use` block and no result for it. Did the search fail?**

The search simply hasn't run yet. This happens when Claude puts a server tool (one Anthropic executes) and a client tool (one your code executes) in the same group of parallel tool calls. The API then returns control to you before running the server tool. You see `stop_reason: "tool_use"` along with a `server_tool_use` block that has no matching result block so far. Run your client tool and send its output back in a `tool_result` block. Once those client results arrive, the API executes the waiting server tool. You don't build a `tool_result` for the server tool yourself.